**How to prepare for and complete Teaching AI Fluency on Claude Academy**

These steps are for an educator who plans to take Teaching AI Fluency, the course on teaching and assessing AI fluency with the 4D AI Fluency Framework.

1. **Finish the foundations course.** Work through AI Fluency: Framework & Foundations before you begin. Teaching AI Fluency touches the foundational concepts only lightly, so the earlier course is the route to deeper understanding.

2. **Check your responsibilities.** It is recommended that you have active duties in teaching or in curriculum development when you take the course.

3. **Arrange access to an AI chat tool.** You should have one for hands-on practice. The examples are shown in Claude.ai, but any chatbot will work.

4. **Set aside 4.5 hours.** That is the listed length of the course, which also includes 1 quiz.

5. **Work through the three sections.**
   - "Introduction and approaches to teaching AI Fluency" has 3 lessons and shows how to scaffold student AI Fluency through the 4D Framework.
   - "Assessing AI Fluency" has 2 lessons and covers the design of assessments and assignments that build and measure student AI Fluency together with disciplinary expertise.
   - "AI's Impact on disciplinary content" has 2 lessons and addresses an institution's capacity to integrate AI responsibly and meaningfully in pedagogy, assessment, and curricula across disciplines.

6. **Take the final assessment.** Once you have finished the course, you have the opportunity to take a final assessment and earn a completion badge.